Anthropic's AI-native SDLC playbook describes traditional planning in the software development lifecycle as a long relay. Before anyone can act on an idea, it moves through backlog entries, user stories, story points and refinement meetings. Ownership of the idea transfers at every handoff. The playbook argues that, as a result, the version that arrives at engineering sits several steps away from what the originator meant.